A developer new to the anthropics/healthcare repository changes one line in the engine behind the Contract Reasoning skill, then spends ten minutes hunting for a compile command and an output folder.

Neither exists. The healthcare plugin's contracts engine is the MCP server at `servers/documents/src/index.mjs`, written as plain runnable `.mjs`. It has no build step and no bundle, so the source is the shipped artifact and his edit is already live.

What he can run is a typecheck. From the `skills/contracts` directory:

```
cd ../../servers/documents && bun run check
```

That command runs tsc over the `.mjs` files via checkJs. To see the change in action, he usually doesn't need a full /contracts session: the contracts `verify` skill notes that most changes can be driven by speaking JSON-RPC to the server over stdio.